**Q: We tuned our thinking settings and use the longer prompt cache on the Claude API. Will I be rewriting those parameters for Claude Platform on AWS?**

Your parameters stay as they are. Adaptive thinking and the effort parameter work on Claude Platform on AWS with the same parameters as on the Claude API. Extended thinking does too, but only on the models that support it.

Prompt caching, which cuts latency and cost by caching parts of a request, is fully available. You can cache tools, system prompts and message history, and you can use the 5-minute TTL (time to live), the 1-hour TTL or automatic caching.